gcloud sign-in, a credentials file, and in-app Google sign-in with scopes wider than the default share one rule for Code sessions over SSH. In Claude Desktop 20.12914.0 or later with Claude Models on Google Cloud (Anthropic managed), users of these methods sign in to Google on the host when it runs macOS or Linux. A credentials file must sit below the user's home directory, at the same place on device and host. The SSH user or root can read that file or the gcloud sign-in. For a Windows host, use a helper script on the user's device; its token is passed to the host.